**Our CLAUDE.md has grown into a wall of text. Is there a plugin that can trim it down, or help me start over?**

MSApps Agents MD Optimizer, a plugin listed in the Claude marketplace, is built for both jobs. It audits bloated agent-instruction files, meaning CLAUDE.md, AGENTS.md, and their variants, and then rewrites them lean. If you would rather not salvage the existing file, the plugin can author a new one from scratch. For that route it follows what its listing calls the 200-line "recipe book" principle. So an overgrown CLAUDE.md can either go through an audit and rewrite or be replaced with a freshly written file.